Lucía drafted her notebook three weeks ago and is only now adding it to the catalog in the Claude Cookbooks repository (anthropics/claude-cookbooks). She is not sure whether the listing should show the day she started writing or the day she adds it, or how to format it.

The `add-registry` command, which tells Claude how to create an entry in `registry.yaml`, settles both questions. The `date` field takes today's date, meaning the day the entry is being generated, in YYYY-MM-DD format: year, then month, then day. The command's template entry writes the value inside single quotes:

```yaml
  date: 'YYYY-MM-DD'
```

When Claude shows Lucía the proposed entry for review, she should expect the current date in that quoted year-month-day form, not the date of her first draft. `date` is one of the six required fields of an entry.